Approve Spend Limit Increase Request is a POST endpoint in the Claude API. It approves a spend limit increase request that is pending. The request is identified by the `spend_limit_increase_request_id` path parameter, and the path ends in `/approve`. Its counterpart for the opposite decision uses the same path ending in `/deny`.

```
POST /v1/organizations/spend_limit_increase_requests/{spend_limit_increase_request_id}/approve
```